Every evening, Luca asks an AI to "teach me data analysis" and reads the long explanations that come back. After three weeks the sociology student has read a great deal, yet he still stalls when he opens a real spreadsheet.

Claude Academy's lesson "AI in career planning," from the AI Fluency for Students course, explains the gap. Skill building with AI requires specific goals and active practice, not passive consumption. In this area of career planning, the AI's role is that of a coach for developing specific capabilities.

Luca would get further by changing two things. First, he replaces the broad wish with a specific goal, such as summarizing his survey results in a table he builds himself. Second, he does the work, attempting the task on his own and using Claude as the coach, instead of only reading what it writes.